# Worked example: pricing repeated requests to Claude Opus 5.5

A team sends the same 100,000-token reference text to Claude Opus 5.5 ten times within a few minutes. Each reply is 2,000 tokens long, and the short questions themselves are ignored here. Prices are quoted per MTok, meaning per million tokens.

**Base prices.** Claude Opus 5.5 charges $4 / MTok for input and $20 / MTok for output.

- Input: 10 × 0.1 MTok × $4 = $4.00
- Output: 10 × 0.002 MTok × $20 = $0.40
- Total: $4.40

**With prompt caching.** Prompt caching writes a prompt to a cache and reads it back on later requests at a lower price. On Claude Opus 5.5 a 5-minute cache write is $5 / MTok, a 1-hour write is $8 / MTok, and a read is $0.20 / MTok. A prompt must reach 512 tokens to be cacheable, which this text easily does. Assume one 5-minute write followed by nine reads:

- Write: 0.1 × $5 = $0.50
- Reads: 9 × 0.1 × $0.20 = $0.18
- Output: $0.40
- Total: $1.08

Choosing the 1-hour write raises the first line to $0.80 and the total to $1.38.

The $0.20 read price is 5% of the $4 input price, a rate that also holds for Claude Opus 5.6, Claude Sonnet 5.6 and Claude Sonnet 5.5. Reads cost 2.5% on Claude Fable 5.2, Claude Mythos 5.2, Claude Fable 5.1 and Claude Mythos 5.1, and 10% on other models.

**With the Batch API instead.** Batch requests take 50% off both input and output, so the uncached $4.40 becomes $2.20.

**With fast mode.** Fast mode moves cost the other way: Claude Opus 5.5 produces output faster at premium pricing, so the base figures above don't describe it.